The Advanced Configuration template, one of the examples in the plugin-dev toolkit's plugin-settings skill for Claude Code plugins, shows the range of values that frontmatter in a `.local.md` settings file can hold. Its sample keys cover booleans (`strict_mode`, `enable_logging`), numbers (`max_file_size`, `retry_attempts`, `timeout_seconds`), a quoted string (`custom_path`), an inline list (`allowed_extensions`) and an unquoted value (`notification_level`).

```markdown
---
enabled: true
strict_mode: false
max_file_size: 1000000
allowed_extensions: [".js", ".ts", ".tsx"]
enable_logging: true
notification_level: info
retry_attempts: 3
timeout_seconds: 60
custom_path: "/path/to/data"
---
```